**Network reachability for an agency's MCP server**

Before adding an MCP (Model Context Protocol) server as a connector in Claude for Government, an administrator should check that members' devices can reach it, along with its sign-in provider when OAuth is in use. No request to Anthropic is required to permit the server's address or the provider's address. The devices are what matter because Claude Desktop makes a direct connection from each member's machine to the connector's server.